**What's the actual risk if the user profile field in the EFS storage template stays blank?**

It widens whom the roles will serve. In the Enterprise Frontier Safeguards (EFS) CloudFormation template, `UserProfileId` defaults to an empty string. Empty means the IAM roles accept the calls Anthropic makes for the entire organization named by `OrganizationId`. If that organization is a company offering Claude to its own customers, those calls can include its other customers.

Filled in, the parameter restricts the roles to calls Anthropic makes for that one customer. So a bucket meant for one customer of such a company must never be deployed without it. The company has the ID; it starts with `uprof_` and must fit `^(uprof_[A-Za-z0-9_]{1,58})?$`. For any other kind of bucket, leave it empty.